GO Biological Process enrichment analysis gets a specialized tool of its own in one Claude marketplace plugin, according to the features named on that plugin's listing. The feature appears there next to multi-library enrichment analysis, which queries multiple Enrichr libraries simultaneously. The plugin in question, built on the Enrichr API, is Enrichr MCP Server.